**Decision Guide: Stay in Claude Sheets or Move the Work Elsewhere**

Claude Sheets is a beta capability in which Claude builds a spreadsheet from a prompt. When the beta launched on November 10, 2026, Anthropic said of it: "The spreadsheet functions are simple for now." That statement is the reason to think about where a piece of work should end up.

**Stay in Claude Sheets** when simple functions cover the job. Claude can produce a sheet with tabs, formulas, formatting and drop-downs, and Anthropic's own examples of requests are a campaign tracker and a hiring budget.

**Export the sheet** when you need all of Excel. Two export formats are offered, .xlsx and CSV.

**Use Claude for Excel** as the other option for that same need. Anthropic names it alongside export for people who require everything Excel provides.

**Carry on in another tool** when you want to continue the work there. Anthropic lists tools including Airtable, Asana, monday.com and Smartsheet as places where work begun in Claude Sheets can continue.

| Your situation | Route |
|---|---|
| A tracker or budget that simple functions can handle | Keep working in Claude Sheets |
| You need all of Excel | Export to .xlsx or CSV, or use Claude for Excel |
| You want to continue in a different tool | Options include Airtable, Asana, monday.com and Smartsheet |